A `role: "system"` message, appended to a Messages API conversation on a supported platform, changes instructions partway through without editing the original prompt. On Claude Opus 5.6 this passes the prefix check, the test that content before a returned thinking block is unchanged, and it keeps prompt cache hits. Claude Opus 4.7, 4.6, 4.5, 4.1 and Claude Sonnet 5 don't support these messages, so code on those models adopts the pattern at the time of the switch.